`"compaction"` is the usual `stop_reason` when a message thread (an append-only conversation the Claude API stores) reaches its threshold compaction trigger, a beta feature. It isn't the only value: if safeguards blocked the summary, `stop_reason` is `"refusal"`. Search the response content for the `compaction` block instead of testing the stop reason alone. Code that trims history to the block plus the last three messages should locate the block directly too. With the Python SDK:

```python
block = next((b for b in response.content if b.type == "compaction"), None)
```